The `/market-trends` slash command, part of the research-agent demo in anthropics/claude-agent-sdk-demos, organizes its research with a "Trend Analysis Framework" of seven numbered parts. In order, they are:

1. Current State of the Market
2. Emerging Trends
3. Technology Trends
4. Consumer/Business Behavior
5. Regulatory and Policy
6. Investment and Funding
7. Expert Predictions

Each part is a heading in the command's prompt, followed by a list of points to examine for the chosen industry or domain.